Hackathon time is short, and a developer prototyping a houseplant-care coach has filled a request with empty placeholder fields, assuming that each one must be present.

Most can be deleted. The CreateAgent request in Claude Managed Agents (beta, header `anthropic-beta: managed-agents-2026-04-01`) requires exactly two fields: `name`, a string of 1 to 256 characters, and `model`. This is a complete body for `client.beta.agents.create` in Python or TypeScript:

```json
{
  "name": "Houseplant coach",
  "model": "claude-opus-5-6"
}
```

Here `model` is a bare string. It can also be an object, in which `id` names the model and `speed`, `effort` and `inference_geo` are optional additions. The smallest object form is `{"id": "claude-opus-5-6"}`. A prototype with no such settings can stay with the string, and other fields such as `system` or `description` can simply be left out.